**A shared folder of leftovers before a SOC 2 audit**

Priya runs operations at a small payroll software company. The SOC 2 auditors arrive in a few weeks, and her policies, vendor contracts and records sit in one folder under names like "policy_v2_final.docx" and "scan0042.pdf". She had planned to spend a weekend opening each file by hand.

Claude Cowork in the Claude desktop app fits this job. It can prepare scattered documents for a compliance audit such as SOC 2, turning a folder of policy documents, contracts and records into an organized, clearly named collection that is ready for regulatory review.

Priya starts a new task in Claude Desktop, gives Claude access to the folder, and states her audit framework and scope in the prompt. Claude then categorizes the documents, renames the files to match, and flags gaps in the documentation.